Tickets at a software company range from quick questions to tangled problems that need real investigation. The support lead wants a fixed order of steps, yet she can't know how much help a ticket needs until someone has looked at it.

Anthropic's Building Effective AI Agents guide describes a hybrid pattern that fits: "sequential workflows with dynamic routing." The process stays linear, but it invokes different agent types based on intermediate results, so what an early step finds decides which agent acts next.

Customer service is the guide's own example. A workflow might start with classification, then route the issue by its complexity to either a simple resolution agent or a complex multi-agent research team. The support lead would make classification the first step and use its result to choose between those two destinations.